**Recording tool execution in a Python MCP server**

Suppose a Model Context Protocol (MCP) server written in Python should note each report it fetches without writing to stdout, which would interfere with the protocol on a local stdio server. The tool below records the report id before returning its result, and it does so with Python's built-in `logging` module, used here as the way to write to stderr.

```python
import logging

from mcp.server import MCPServer

mcp = MCPServer("reports")
logger = logging.getLogger(__name__)


@mcp.tool()
async def fetch_report(report_id: str) -> str:
    """Fetch a report by id."""
    logger.info("Fetching report %s", report_id)
    return f"Report {report_id} is ready."
```